Event Access in the Zoom Events API covers event access links through five endpoints. The granular OAuth scopes reference of the Zoom plugin for Claude assigns one base scope to each, plus an `:admin` variant:

| Endpoint | Base scope |
|---|---|
| List event access links | `zoom_events:read:list_access_links` |
| Get event access link | `zoom_events:read:access_links` |
| Create event access link | `zoom_events:write:access_links` |
| Update event access | `zoom_events:update:access_links` |
| Delete event access link | `zoom_events:delete:access_links` |